`sandbox.autoAllowBashIfSandboxed` works together with `sandbox.enabled` in Claude Code. The `enabled` key keeps the Bash sandbox on, and the auto-allow key lets most sandboxed commands run without a permission prompt. Set both in your `sandbox` block:

```json
{
  "sandbox": {
    "enabled": true,
    "autoAllowBashIfSandboxed": true
  }
}
```

In managed settings, which an organization deploys, placement matters. To set the key to `true` there, add it to the `sandbox` block of your highest-ranked managed source.